**How much of my Python code gets rewritten if I move from the regular Claude API client to Claude Models on Google Cloud (Anthropic managed)?**

Two lines: the import and the client constructor. Method calls stay as they are.

```python
from anthropic import AnthropicGoogleCloud

client = AnthropicGoogleCloud()

message = client.messages.create(
    model="claude-opus-5-6",
    max_tokens=1024,
    messages=[{"role": "user", "content": "Hello, Claude"}],
)
print(message)
```

The `AnthropicGoogleCloud` client is in beta and installs with `pip install -U "anthropic[google_cloud]"`. It uses Google credentials rather than an API key. Before running it, have Application Default Credentials, the `roles/claude.user` role, your project and your workspace ID in place. This example calls Claude Opus 5.6, so an organization with a zero data retention (ZDR) arrangement should first check that the arrangement applies to that model.